Which model writes most of the tokens when two Claude models share one request? In the setup where a faster, lower-cost model is paired with a more intelligent one, the faster model does most of the generating, and the more intelligent model is called on for planning rather than for bulk output. The Claude API calls the first role the executor and the second role the advisor. This arrangement belongs to the advisor tool, a server-side tool in beta.